**403 when setting a default on a teammate's plugin marketplace**

*One of our engineers keeps her own personal marketplace of plugins. As the admin of our Claude Enterprise org, I figured I could set its default install behavior like I do for the company ones, but the call comes back 403. What am I missing?*

That result is expected. The Plugins API's Update Plugin Marketplace endpoint, `POST /v1/organizations/plugin_marketplaces/{marketplace_id}`, works on marketplaces that belong to the organization. It cannot update a member's personal marketplace, and a request that targets one is answered with HTTP 403. Point the request at the ID of one of the organization's own marketplaces if you want to set `default_installation_preference`.